**Can I keep Calendar on but switch Gmail off in Claude, or is Google all-or-nothing?**

Each one has its own switch. Claude treats Gmail, Google Calendar, Google Drive, Google Docs, Google Sheets, and Google Slides as individual connectors, and you can enable or disable them separately from the chat interface.

Click the plus sign, hover over "Connectors," and toggle each connector on or off. In your case, leave Google Calendar on and turn Gmail off. Keep in mind that the Docs, Sheets, and Slides connectors, which handle live editing, are separate from Google Drive and have their own toggles in the same place.